**Can the Patsnap IP Plugin check a search report someone already wrote?**

Yes, through the `patent-search-report-reviewer` skill. This part of the Patsnap IP Plugin for Claude reviews and quality-checks existing reports. It covers patent search reports, novelty and inventive-step reports, freedom-to-operate (FTO) reports, EoU reports and invalidity search reports. EoU also appears in the name of the plugin's `ip-eou-investigation` skill, which looks for third-party products that may use your own patents. Among the things the reviewer skill checks in a report are the search terms and queries, the selected references and the original evidence.